On the Enterprise plan, an organization can have Claude wait before posting anything produced by a member's connector task in Slack, holding each result until that member reviews it. An Owner can also add topics to the sensitive-content check. Neither choice can be varied by workspace or channel, since both cover the entire organization. In the Claude Tag admin settings, look under **Claude's access** for the tab named **Personal connectors**.